**Q: As a solo I have no board and no boss. What does the claude-for-legal litigation interview ask about my clients, and why does it want one of my update emails?**

On its solo path, the litigation-legal plugin's `/cold-start-interview` skill from Anthropic asks how often you update clients, in what form, and your default posture on settlement conversations with them. It captures your own case-value or exposure framework and asks whom you call for a second opinion: a name, a role, or "nobody — I decide on my own." The skill treats a written client update as the solo equivalent of an in-house board memo, since it communicates status to your stakeholder. If you share a redacted one, Claude is told to extract its structure and tone for the house-style section.